**Getting a screenshot file into Linear**

A field technician's app captures a screenshot whenever a kiosk crashes, and developer Bongani wants that image stored in Linear for the bug report. He has raw bytes, with no public web address to link to.

For binary attachments, the linear-api skill reference in Anthropic's claude-tag-plugins repository describes a two-step upload in the Linear GraphQL API. First he calls `fileUpload(contentType, filename, size)`, which hands back a pre-signed upload URL in this shape:

```graphql
{ uploadFile { uploadUrl assetUrl headers } }
```

Second, he sends the file's bytes with an HTTP PUT to `uploadUrl`. The two URLs have different jobs: `uploadUrl` is where the bytes go, and `assetUrl` is the address used to refer to the file afterwards. Once the PUT is done, Bongani references the screenshot by its `assetUrl`.